**The handoff message for time away in Claude Tag**

A handoff message lets your own Claude Tag channel, a Slack channel you set up for you and Claude alone, cover for you while you're out. Write it as a single message, post it in that channel before you leave, and pin it. Then give Claude two instructions: answer questions from that message, and pause the channel's standing work, meaning the posts scheduled to run there, such as a weekly digest.